Metadata and documentation each have their own location in a Claude Code plugin, an extension for Anthropic's agentic coding tool. Under the standard structure, documentation goes at the top level of the plugin's folder, while metadata goes one level down in a dedicated directory. For a plugin folder called `plugin-name`, the two files are `README.md` and `.claude-plugin/plugin.json`:

```
plugin-name/README.md
plugin-name/.claude-plugin/plugin.json
```